**Q: If I install lots of Agent Skills, doesn't the agent read every one of those files into its context as soon as it starts?**

No. Agents that support Agent Skills manage context with an approach called progressive disclosure. At startup, the agent loads just two things for each available skill: its `name` and its `description`. That is enough for it to judge when a skill might be relevant.

The full `SKILL.md` enters the context later, at the point where a user's task matches that skill's description. The agent then reads the whole file and follows its instructions. Until such a match happens, a skill occupies only the room taken by its name and description.